`web_search_20260209` and `web_fetch_20260209` are the tool types for web search and web fetch with dynamic filtering on the Claude API. A request lists both in its `tools` array, named `web_search` and `web_fetch`. Anthropic's example request from February 17, 2026 uses the model `claude-opus-4-6`:

```json
{
  "model": "claude-opus-4-6",
  "max_tokens": 4096,
  "tools": [
    {
      "type": "web_search_20260209",
      "name": "web_search"
    },
    {
      "type": "web_fetch_20260209",
      "name": "web_fetch"
    }
  ],
  "messages": [
    {
      "role": "user",
      "content": "Search for the current prices of AAPL and GOOGL, then calculate which has a better P/E ratio."
    }
  ]
}
```